A freelance copywriter has built up a notes file of prompts copied from other people. It is her whole method for using AI, and she suspects that being competent involves more than a list of phrases. She would like to know what else she should be developing.

Claude Academy's course "AI Fluency: Framework & Foundations" gives her a broader target, called AI Fluency. Its lesson "Why do we need AI Fluency?" describes this fluency as the development of four things that help a person interact with AI systems: practical skills, knowledge, insights and values. Measured against that description, the copywriter has four areas to grow in, and values sit on the list alongside practical skills. Together, the four are meant to make her interactions with AI effective, efficient, ethical and safe.